An overnight report generator lost a long database export when API requests kept failing. Its owner had assumed that ten retries would cover a long outage. The program is Anthropic's reference Python loop for async tools on the Messages API, which runs slow work in the application while Claude holds a `"running"` result.

```python
client = anthropic.Anthropic(max_retries=10)
```

Ten is higher than the SDK's default of 2, and it gets the loop through a short overload. Those retries usually finish in less than a minute, though, taking longer when the API says how long to wait.

The loop ends if the final retry fails as well, or if the error is one that the SDK doesn't retry. Its `finally` block then stops the running work, which is what ended the export.